`Invalid claude_file_id format` and `Invalid claude_gen_file_id format` are the Claude Compliance API's 400 `invalid_request_error` messages for a file ID in the path that the endpoint does not accept. The first comes from `/v1/compliance/apps/chats/files/*` and the second from `/v1/compliance/apps/chats/generated-files/*`. When the request already targets the right endpoint for that kind of ID, the ID was truncated or altered. Copy it again from the response that returned it.